**Header or body for the user profile ID? I've seen both in Claude code samples and I'm confused.**

Both are right, on different surfaces. The ID in question is the `uprof_` value that identifies one of your end customers.

On the Claude API, it travels in the `anthropic-user-profile-id` header. That also holds for `/v1/chat/completions`, the OpenAI SDK compatibility endpoint, where the API ignores `user_profile_id` in the request body, so only the header counts.

Amazon Bedrock is the opposite case: the ID goes in the request body instead of the header. Claude Managed Agents sessions ignore user profile IDs. If you use another cloud platform, check its rules, since the platform determines how you send the ID.